**Q: After compaction my Claude agent forgets details I care about. Fix?**

Write a custom summary prompt. SDK-based context compaction (`compaction_control` in the Claude Agent Python SDK) replaces the history with a model-written summary, and summaries can omit things. The November 24, 2025 Claude Cookbook tutorial recommends custom summary prompts to preserve critical information. Its own structured prompt asks for a task overview, current state, important discoveries, next steps and context to preserve, wrapped in `<summary></summary>` tags.

In a manual chat loop, you send that prompt yourself. Here `SUMMARY_PROMPT` holds your text and `MODEL` names your model:

```python
summary_response = client.messages.create(
    model=MODEL,
    max_tokens=4096,
    messages=messages + [{"role": "user", "content": SUMMARY_PROMPT}],
)
```

For Opus 4.6, the tutorial recommends server-side compaction instead of the SDK-based approach.